Setup turned down your certificate authority (CA), the reason has nothing to do with the 90-day server certificate requirement, and you now have a new CA for your MCP tunnel in Claude Enterprise. Don't supply the new CA yet: add it to the tunnel first. If this is a first install, go back to the Helm or Docker Compose certificate setup and run through one part again with the new CA, the part called **Your own CA**.